A developer who wants Claude Code to test a web app, read console logs while debugging, fill in forms, or pull data out of web pages needs to give it a browser to work in. Claude Code gets that browser automation, in both its CLI and its VS Code extension, by connecting to the Claude in Chrome browser extension. The connection depends on a Pro, Max, Ultra, Team, or Enterprise plan directly from Anthropic and on signing in with `/login`.